Two odd reports reach the operator of a veterinary-scheduling tool after she restores last Monday's database backup of self-hosted Claude Managed Agents. A worker machine that she locked out on Wednesday could authenticate again, and the credential she issued to a new machine on Friday no longer exists.

Both come from one cause. Workers authenticate with environment keys, and a restore puts those keys back as they were in the backup. Revocations made afterward are undone, and keys created afterward are gone.

Three `cma-server-admin` subcommands, run from the old archive's top directory, repair this:

* `list-keys` shows an environment's keys.
* `revoke-key` revokes a key again, such as Wednesday's.
* `mint-key` issues a new key for one of your own workers whose key is missing, such as Friday's machine.

She does this after starting the old server and before starting the sandboxes.